After a credential is added to a Claude Tag Bundle through the beta Create Bundle Credential endpoint, the HTTP 200 response describes it without revealing the secret: a bearer credential's `auth.headers` entries carry a `name` only. The body has an `id` such as `apc_01SvpyRQK3nN6eH9uhRA7n1q`, along with `allowed_hosts`, `auth`, `bundle_id`, `created_at`, `display_name`, `last_used_at`, `path_prefixes`, `read_only`, `type` and `updated_at`. A null `last_used_at` shows that the credential has never been sent. The object's `type` is `bundle_credential`.